# Interview practice: explain Enterprise Frontier Safeguards to a cloud architect

*Prompt:* "In two minutes, tell me what Enterprise Frontier Safeguards is and what my team would have to run."

*Model answer.* Enterprise Frontier Safeguards, or EFS, launched in beta on November 23, 2026. It is Zero Data Retention (ZDR) for eligible organizations that use Claude's most capable models, and it was offered on Claude Platform, Claude Platform on AWS, and Claude Models on Google Cloud (Anthropic managed). Anthropic doesn't retain the prompts and responses. Encrypted copies, named Sealed Safety Data, are delivered to a bucket in the customer's own cloud account, and that bucket is what your team runs.

*Follow-up:* "One of my workspaces uses Anthropic-managed storage."

That workspace isn't on EFS, since Anthropic is the one storing its Sealed Safety Data.

*Follow-up:* "Can we configure it by API on Google Cloud?"

The data controls API, added in beta on November 24, 2026, sets the Cloud Storage buckets and Cloud KMS keys that EFS uses for a project on Google Cloud's Agent Platform. Setting either one needs Anthropic's approval, so the plan must include that step.

*Follow-up:* "How would we notice a broken bucket?"

Buckets used as customer-owned storage get a daily check from Anthropic. From November 23, 2026, organization webhooks (in beta) sent `external_storage.failed` for a failed check and `external_storage.recovered` when the bucket passed again.

*What graders look for:* the beta status, the eligibility condition, the Anthropic-managed storage exception, and the approval requirement.